Channel access in Claude Tag (Claude working inside Slack channels) determines what a channel session can reach. It is set per Slack channel, and the session acts through the connections that an organization admin set for that channel. For example, when Claude is asked for a launch status in `#launch-week`, it can cross-check the launch plan by way of that channel's Drive connection. One-to-one DMs work differently and use the person's own claude.ai connectors.